# Annotated Setup Script: Getting Local Files into Four `ant` Commands

This setup script for a support bot moves local files to the Claude API with `ant`, Anthropic's command-line tool. `ant` has a file reference syntax: a quoted string such as `"@./prompt.txt"` is swapped for the contents of that file. The swap happens inside a body sent on stdin and inside a structured flag value (a flag that takes relaxed YAML or JSON). Each step below sits on one side of that rule.

**Step 1: create the agent.** The `--system` flag on `beta:agents` is a plain scalar flag, and it would send the path as written. The prompt therefore goes in a heredoc:

```sh
ant beta:agents create --name "Support Bot" --model '{id: claude-sonnet-5-6}' <<'YAML'
system: "@./prompts/support.txt"
YAML
```

**Step 2: override the prompt for one session.** On `ant beta:sessions create` the safe location flips. In a stdin body, `agent.system` is one of the nullable strings inside an object that cannot load a file, so the path would arrive as text. The script passes the whole object as a flag:

```sh
--agent '{type: agent_with_overrides, id: ..., system: "@./prompt.txt"}'
```

**Step 3: seed a memory.** The `--content` flag on `ant beta:memory-stores:memories` behaves like `--system`: given an `@path`, it sends those characters rather than the file. The script sets that field in a stdin body, where the reference is resolved.

**Step 4: upload a reference document.** `--file` on `ant files upload` natively expects a path, so it gets a bare one:

```sh
ant files upload --file ./handbook.pdf
```

Steps 1 to 3 use commands with the `beta:` prefix, which makes `ant` set the right `anthropic-beta` header automatically.